Inspecting or changing the models in an Agility instance through an AI assistant involves tools named for what they handle. For component models there are `get_component_models`, `get_component_model_details` and `save_component_model`. Content models have `get_content_models` and `get_content_model_details`, while `save_container` is named for containers. These six tools are among those the Claude marketplace lists for the Agility CMS MCP server.